Rashid builds a Model Context Protocol (MCP) client for a logistics team. Dispatchers choose a country first and a city second, and he wants the server to know the chosen country when it is asked for city suggestions. So far he has been stuffing both into one string.

The `completion/complete` request, with which a client asks a server for completion options, has an optional `context` parameter for this purpose. In MCP schema version 2026-07-28, `context` contains an optional `arguments` field, a map of string keys to string values holding previously resolved variables in a URI template or prompt. This excerpt of `params` leaves out the required `_meta` and `ref`:

```json
{
  "argument": { "name": "city", "value": "Ly" },
  "context": { "arguments": { "country": "France" } }
}
```

The values in `arguments` must be strings.